An executive assistant's Claude pane is acting oddly, and a colleague suggests the usual fix: log out and log back in. She uses Claude in Word for board minutes and in Outlook for email drafts, and she doesn't want to lose either set of chats.

In Claude for M365 the outcome depends on the app. Signing out of Claude and back in does not change her identity, so Excel, PowerPoint, and Word show the same conversations as before. Outlook is the exception. Outlook conversations in the same storage are deleted, because Claude for Outlook data is removed at a sign-out or an account switch. Her Word chats about the minutes will still be listed when she returns, but she should not expect the Outlook chats to survive, so she should finish with them before signing out.